A database administrator, Anneliese, has to design a table for the messages that Anthropic sends her insurance-software company, and she needs the column list.

Those messages arrive as notice objects from List Review Notices (`GET /v1/compliance/review/notices`) in the Claude API's beta Compliance API. Each one has these fields:

- `type`: always `compliance_review_notice`
- `id`: the unique ID, `rvn_...`
- `case_ids`: the cases (`rvc_...`) that it is about
- `created_at`: when Anthropic sent it
- `kind`: an object saying what kind of notice it is
- `message`: the text of the notice
- `organization_id`: the UUID of the organization it is for
- `respond_by`: the time by which Anthropic asks for an answer, or null

She uses `id` as the primary key because it is unique, allows nulls in `respond_by`, and keeps `organization_id` so that each row shows which organization the notice addresses.